"We set a generous cap and have barely used it," writes the owner of a plant nursery whose care-tag generator has stopped producing text. The app's error screen says a spending limit was hit.

The screen is reading one code too narrowly. In Linked billing (beta), where Claude API requests are charged to a customer's Claude organization, `linked_organization_spend_limit_reached` has three causes. The customer's spend through the app reached their cap, their organization reached its own monthly spend limit, or no credit on their account can pay. An owner far below the cap can still receive it for either of the other two reasons, so the message should list all three.

A separate code, `user_profile_not_billable`, can mean the organization can't be billed, such as when it has no billing set up. On `/v1/messages`, both codes arrive in `error.details.error_code`.